How can a developer confirm that a second model handled a turn? Consider two responses from the Claude API's server-side fallback beta. One is a refusal that a fallback model also declined, which calls for rewording the request. The other is a fallback model's answer lacking any `fallback` block, because sticky routing delivered the turn straight to that model without a refusal first. In both responses, the evidence that a fallback model ran is the `fallback_message` entry.